To bring a Claude Enterprise organization's Inference hooks back by hand after the circuit breaker has tripped, start with the AI security server, the endpoint that returns allow or deny verdicts. Its sustained failures caused the trip, so it needs fixing before anything else. With the server working again, an Owner or Primary owner resets the breaker from the Inference hooks settings page by switching **Enforce verdicts** on again.